Timing decides which Access Transparency events on Claude Platform are tamper-evident. An event about Anthropic staff access is committed to a signed, append-only record only if it was recorded after that record was created for the organization, so earlier events are absent from it. Verifying the record does not depend on Anthropic's serving systems. It is called the transparency log, and it is in beta.